**A database copy lists files but lacks their contents**

Someone who copies only the database of a self-hosted Claude Managed Agents server gets each file's name, its size, and its owner. What the file actually contains isn't in that copy. The server puts contents in a separate file store, which is a bucket or a directory of yours. This split applies when the Files API has been turned on for the server.